Ten seasons of amateur football match data sit in a sports statistics site's database, and the owner wants a written recap of every game. The current script calls Claude once per match and waits for each reply, paying full price even though no visitor is waiting for the text.

The Message Batches API on Claude Platform suits this backlog. It accepts ordinary Messages API requests at `POST /v1/messages/batches` and works through them asynchronously, so the script hands over the whole set and collects the answers later. In exchange, the work costs 50% of standard prices, and that halving covers all token usage. With the Anthropic Python SDK, the developer submits the recaps through `client.messages.batches.create(requests=[...])`. Most batches finish within 1 hour, and the maximum is 24 hours.